A festival producer wonders whether one spreadsheet can serve both her own follow-ups and her audio-visual (A/V) vendor. She currently keeps separate files for each.

A Claude Academy example shows what Claude can produce. There, Claude searched an organizer's Gmail for conference speaker confirmations and built one tracker with several sections:

- **Speaker Directory:** each speaker's details, with bio status color-coded green if submitted and yellow if pending.
- **Production Overview:** session counts by time slot with automatic formulas.
- **Technical Production:** a sheet formatted for the A/V vendor, listing sessions needing rehearsal and equipment requirements.
- **Materials Tracking:** the speakers who still owed bios, with their contact info.

To get something similar, the producer enables Claude's Gmail integration in the connectors directory, toggles it on in the chat bar, and describes the details and sections she needs.